# Five wrong assumptions about tool runner streaming

The tool runner is a beta helper in several Claude SDKs that runs tools, handles the request/response cycle and manages conversation state. Streaming lets code process each turn's response as it arrives. These assumptions about it are mistaken.

**"One flag enables it in every language."** Only two SDKs use a parameter. The full picture:

| SDK | How streaming is enabled |
| --- | --- |
| Python | `stream=True` |
| TypeScript | `stream: true` |
| C# | `runner.Streaming()` |
| Java | `runner.streaming()` |
| Ruby | `runner.each_streaming` |
| Go | `NewToolRunnerStreaming`, then `runner.AllStreaming(ctx)` |

**"The method name is identical in C# and Java."** The capitalization differs: `Streaming()` in C#, `streaming()` in Java.

**"Any SDK with a tool runner can stream from it."** PHP is the exception. `$client->beta->messages->toolRunner(...)` exists and can be iterated for messages, yet the PHP runner currently offers no streaming.

**"Rust is in the same position as PHP."** The gap is wider there. The Rust SDK lacks a tool runner entirely, so a streaming variant cannot exist either. Rust code uses the manual loop, handling tool calls, tool results and the conversation itself.

**"Reading a Java stream to the end is all that's needed."** `runner.streaming()` produces one `StreamResponse<BetaRawMessageStreamEvent>` per turn, and each should be closed once used. A try-with-resources statement inside the loop does the closing:

```java
for (StreamResponse<BetaRawMessageStreamEvent> stream : runner.streaming()) {
    try (stream) {
        stream.stream().forEach(event -> IO.println("event: " + event));
    }
}
```